Marcus, who manages inventory for a small warehouse, had capped how many rows his lookup tool could return by setting a number in an environment variable. On his new computer the tool returns everything, and a second tool fails outright. Both tools are local MCP servers that came over in a Claude Desktop on third-party (3P) export, and that export leaves the values of those servers' environment variables empty. Until the values are entered, a server might not work, or it might run without a limit that a variable used to set.

He doesn't have to recall the values from memory. They are in the same config file on the old device. Marcus reads them there, quits Claude Desktop on the new computer, enters them in the config file, and opens the app again.